**Q: What shows up at the end of a research turn in the Chat SDK × Claude Managed Agents quickstart? Do the tool calls disappear on reload?**

Two things close each turn, and the tool calls are kept. First is the tool-call trace, a message written as a fenced code block tagged `tools`, which the page renders as a collapsible list. When a transcript is replayed, the trace is re-derived from the Managed Agents session's event log. The relevant code is `toolsFence` in `src/brief.ts`.

After the trace comes a "Brief ready" card, a JSX card made with Vercel's Chat SDK and defined in `src/card.tsx`. In the browser, the page takes the card's web fallback and renders it as a styled card.